**Questions from an organization owner who keeps getting refused in Claude Tag**

*I own this organization. Why can't I turn Claude off for a channel in claude.ai?*

Claude Tag read-only mode is on. The mode makes claude.ai and Slack reject certain changes made by hand, and ownership grants no exemption: what is refused for other people is refused for you too. It belongs with the Claude Tag API, a beta (header `experimental-claude-tag-2026-10-21`) that only Claude Enterprise organizations can use.

*Is there a place where the on/off switch still works by hand?*

No. The switch is the `enabled` setting, and manual edits to it are refused with no exception. The guest policy, `guest_policy`, is treated the same way. The setting rules reach four places: channels, group direct messages, workspaces, and the Slack defaults, which are Claude Tag's **Slack** page in claude.ai.

*Can an engineer make the change through the API for me?*

Not in every case. A few refused changes are missing from the API whether the mode is on or off. A refused setting change on the Slack defaults is one. Others are disconnecting a workspace or Enterprise Grid and attaching a Bundle (which gives Claude access through contents such as repositories and credentials) to a group direct message. For these, an organization owner has to turn read-only mode off first.

*I only want to disconnect one workspace. Could I uninstall the Slack app instead?*

The mode refuses a disconnect in claude.ai, for a workspace or a Grid, but it allows uninstalling Claude's Slack app. Weigh the cost first: an uninstall can disconnect the workspace and can also delete that workspace's data.